A Claude user who can view an artifact and makes their own copy leaves the original unchanged and owns the new, independent artifact. To trace that copy in the Compliance API feed, read `source_claude_artifact_id` for the original, `claude_artifact_id` for the copy, and `actor` for the person who made it. The copied version is in `source_claude_artifact_version_id`, which may be absent or null. The activity type is `claude_artifact_duplicated`:

```
GET /v1/compliance/activities?activity_types[]=claude_artifact_duplicated
```